Turning results into defensible outputs is the goal Anthropic sets for the last of three research stages that Claude Science covers. The outputs in question are figures that carry provenance (a record of their origin), methods sections that agree with the code, and manuscripts whose editing happens in place. The Claude Science product guide labels this stage "Polish and publish."